**Q: Claude Code printed "Couldn't save your login". Is that related to the "Not logged in" message I got earlier?**

They belong to the same category. The Claude Code error reference classes both as authentication errors, along with a third sign-in message:

- `Not logged in · Please run /login`
- `Couldn't save your login`
- `Sign in again to take your previous account or API key off the config file.`

The first one names its own next step, which is to run this command inside Claude Code:

```
/login
```

For what each message means and how to recover, open the authentication part of code.claude.com/docs/en/errors.